The `limit` query parameter on the Claude API's List Compliance Groups endpoint (`GET /v1/compliance/groups`) sets the maximum number of results that a response returns. It is an optional number. When a request leaves it out, the default of 500 applies. Allowed values run from a minimum of 1 to a maximum of 1000.

```bash
curl "https://api.anthropic.com/v1/compliance/groups?limit=1000" \
    -H 'anthropic-version: 2026-10-21' \
    -H "Authorization: Bearer $ANTHROPIC_COMPLIANCE_API_KEY"
```